`egress.mode`, which sets what sandboxes can reach, should be final before self-hosted Claude Managed Agents on Kubernetes runs real sessions. A change to or from `closed` or `gateway` makes existing sandboxes stop working, and their `/workspace` files are deleted when you replace them. If you want `gateway` from the start and the sandboxes aren't installed yet, follow the steps for turning on the egress gateway, and in their last `helm` command write `install` in place of `upgrade`.